**Residual risk in a secured Managed Agents deployment**

Claude Managed Agents (beta) security settings leave some risk in place after they are applied: they lower it and do not remove it. One remaining path is the agent's own output. Data that the agent is allowed to read can still appear in its reply or in tool output. For that reason, do not put data in the sandbox if it must never leave the sandbox.